Two skills in Anthropic's Customer Support plugin address a cadence, meaning how regularly something recurs. Follow-up cadence appears together with escalation tiers, a structured format for escalations and impact assessment in the skill called `escalation`. Review cadence appears together with standards for article structure, writing for searchability and maintenance in the skill called `knowledge-management`.